**What comes back when a memory store is retrieved on Amazon Bedrock**

Calling `GET /anthropic/v1/memory_stores/{memory_store_id}` on Amazon Bedrock gives the caller one object describing the requested store. That object stands for a `memory_store`, which Managed Agents uses as a named container for agent memories, in its Amazon Bedrock form. The Retrieve a Memory Store endpoint is in beta, and the return type's name reflects both the beta status and the platform: `BetaManagedAgentsBedrockMemoryStore`.